**How to launch a full eval pass in a hill-climbing round**

In eval hill-climbing for a Claude-powered app (`/claude-api hillclimb`), every round applies one change and then re-scores the app on a fixed eval. These steps cover the run, with `vN/` standing for the round's directory.

1. Have the runner print the scope it resolved: case count × reps × model × estimated cost, where reps are repeated runs of each case. Compare that with the approved plan. If the dry run resolves a different number of cases than the plan, stop and find the cause. A mismatch is never a warning to note and move past.
2. Run every case at the chosen rep count. Using the entire set in each round keeps all scores in the history directly comparable.
3. Set concurrency as high as the rate limit allows, since the loop advances only as fast as each pass finishes. This advice has a condition: retries must back off with jitter. Where quota is shared, full concurrency combined with a hot retry loop converts another user's traffic burst into zero scores for your cases.
4. Write the outputs into the round's directory:

```
vN/results.jsonl              per-case results
vN/summary.json               aggregate
vN/traces/<id>_rep<k>.json    transcript for every case
```

Leave `trajectory/scores.tsv` out of the runner's duties. The report builder, in either its full or its lite form, regenerates that file from the outputs above.